`defer_loading` marks a tool as deferred behind tool search instead of loaded up front. In Anthropic's 20-issue triage job on Claude Sonnet 5 with prompt caching on, marking the added tools this way held the run cost at $0.55 to $0.56 for every catalog size from 7 to 502 tools. At 502 tools that was 45% less than loading all definitions. Every run, with or without tool search, answered 15 to 18 of the 20 issues correctly. No run called a deferred tool.